A coworking chain runs each city as a child organization under one parent, and its developer stores their IDs in mixed forms: some as `org_...` tags, some as UUIDs. The goal is one scheduled job checking every city's signed record of Anthropic access events. A parent-organization Compliance Access Key can read the Access Transparency transparency log (beta) of each enrolled child, one log per request, so the job loops and names the child in `organization_id`. Either ID form is accepted.

```bash
curl --fail-with-body -sS \
  "https://api.anthropic.com/v1/compliance/transparency_log/checkpoint?organization_id=$CHILD_ORG" \
  -H "x-api-key: $ANTHROPIC_COMPLIANCE_ACCESS_KEY" \
  -H "anthropic-version: 2026-10-21"
```

Leaving the parameter off with a parent key returns `400`. A city using its own organization-level key can skip `organization_id`; if it sends one, the value must name that key's own organization.